**Someone said a key alone isn't enough for Claude on Microsoft Foundry. What else does the Go config want?**

It also wants the resource. In the Anthropic Go SDK, the Foundry client comes from this package:

```go
import "github.com/anthropics/anthropic-sdk-go/v2/foundry"
```

Call `foundry.NewClient(cfg)` with a `foundry.ClientConfig` value. On that config, set `Resource` together with one credential: `APIKey`, or `AzureADTokenProvider` if you authenticate with Microsoft Entra ID. You can supply the key and resource through the environment instead, using `ANTHROPIC_FOUNDRY_API_KEY` and `ANTHROPIC_FOUNDRY_RESOURCE`.